The cost forecast for an aircraft-maintenance assistant keeps missing. Every mechanic's question reuses the same long manual, and the spreadsheet applies one price to that reused text regardless of model.

With prompt caching, storing the repeated text is a cache write and reusing it is a cache read. The read price depends on the model. Per MTok (million tokens), it is $0.20 on Claude Fable 5.2 and $0.25 on Claude Fable 5.1, each 0.025x the input price, but $1 on Claude Fable 5 and Claude Mythos 5. For 100 million tokens read from cache, that means $20, $25 or $100.

The forecast needs one row per model, plus writes. On Claude Fable 5.2, a 5-minute cache write costs $10 per MTok and a 1-hour write costs $16. The cache minimum on the three Fable models is 512 tokens.